To build sensitivity tables for IRR (internal rate of return) and MOIC (multiple on invested capital), the command is `/returns`, and to review portfolio company performance it is `/portfolio`. Preparing for a diligence meeting or expert call uses `/dd-prep`, while a due diligence checklist comes from `/dd-checklist`. An investment committee memo is drafted with `/ic-memo`, and the portfolio's highest-leverage AI opportunities are scanned with `/ai-readiness`. These six slash commands belong to the Private Equity plugin for Claude.